**Seven options for a dispatch assistant**

A bike-courier company keeps one chat open per dispatcher for the entire day and wants morning traffic summarized while new jobs stream in. Its deployment is Microsoft Foundry hosted on Azure, and the engineer's first pick is Claude Opus 5.6.

Background compaction fits the need: this Messages API beta (`compact-2026-09-04`) produces the summary in a second request and lets the app swap it in when ready. Azure-hosted Foundry supports it on seven models only, namely Claude Opus 5.5, Opus 5, Opus 4.8, Sonnet 5.6, Sonnet 5.5, Sonnet 5 and Haiku 5.5.

Opus 5.6 is missing, as are Opus 4.7, Opus 4.6, Sonnet 4.6 and every Fable and Mythos model. Foundry hosted on Anthropic has the longer list, Opus 5.6 included. The engineer either selects one of the seven or uses the Anthropic-hosted option.